**`headersHelper`**

`headersHelper` is a string field of a `websearch` entry in the `managedMcpServers` key of Claude Desktop on 3P. It names a script that prints the auth header as a JSON object to stdout. The script runs before each request, and its output is cached for the time set in `headersHelperTtlSec`. The path below is an example.

```json
{
  "name": "web-search",
  "server": "websearch",
  "provider": "exa",
  "headersHelper": "/usr/local/bin/search-headers",
  "headersHelperTtlSec": 300
}
```